**Who starts a workflow run, and what steers it**

In the Claude Managed Agents beta, an agent with dynamic workflows enabled can write a workflow and execute it as a run, with other agents working on the pieces. The decision to begin belongs to the agent. A developer states the work in a `user.message`, and the agent then judges whether to start a run and authors the workflow. The API offers no call for starting one directly, although a user may request a run in the text of a `user.message`.

The system prompt is therefore the developer's main control, and it does two jobs.

The first is drawing the line between large and small tasks. A good prompt names the kinds of work in the agent's own domain that deserve a run, such as scanning a whole repository or checking many sources. It also names the small tasks that the agent should finish alone. The instruction "always use a workflow run" should never appear: each agent inside a run consumes tokens, so runs are kept for the tasks that need them.

The second job is shaping the run. Since the workflow is written from what the prompt says, extra lines can add a review pass, say what happens when an agent fails, pass along the date and time, or cap the duration.

Duration shows how this works. Unless the agent sets something shorter, a run lives for 24 hours. A prompt line asks for less:

```text
Give the run a one-hour time limit.
```

Choose a figure under 24 hours that is a few times what the work should take. A job expected to finish in about twenty minutes suits the one-hour line above.